When users leave a Zoom Video SDK session, the Zoom plugin's Raw Video Capture example for Windows cleans up after each of them:

```cpp
void onUserLeave(IZoomVideoSDKUserHelper* helper,
                 IVideoSDKVector<IZoomVideoSDKUser*>* userList) override {
    for (int i = 0; i < userList->GetCount(); i++) {
        StopCapture(userList->GetItem(i));
    }
}
```

Cleanup follows a fixed order: `unSubscribe` is called on the user's raw data pipe with the capture delegate, then that delegate is deleted, and finally the pipe and capture are erased from their maps. Captures still present at the end are deleted by the `MyDelegate` destructor. The per-user teardown sequence is implemented in `StopCapture`.